**The `<p:pic>` image element in the pitch-deck skill**

`<p:pic>` represents a slide image in the XML reference of the pitch-deck skill (Pitch Agent plugin, anthropics/financial-services). It has three parts. `<p:nvPicPr>` holds `<p:cNvPr>` and the `<a:picLocks noChangeAspect="1"/>` lock, `<p:blipFill>` points to a relationship ID through `<a:blip>` and stretches the image, and `<p:spPr>` sets position, size and `rect` geometry. The logo example sits at the slide's top right, with coordinates in EMUs.

```xml
<p:pic>
  <p:nvPicPr>
    <p:cNvPr id="99" name="Company Logo"/>
    <p:cNvPicPr>
      <a:picLocks noChangeAspect="1"/>
    </p:cNvPicPr>
    <p:nvPr/>
  </p:nvPicPr>
  <p:blipFill>
    <a:blip r:embed="rIdLogo"/>
    <a:stretch>
      <a:fillRect/>
    </a:stretch>
  </p:blipFill>
  <p:spPr>
    <a:xfrm>
      <a:off x="10800000" y="200000"/>
      <a:ext cx="800000" cy="600000"/>
    </a:xfrm>
    <a:prstGeom prst="rect">
      <a:avLst/>
    </a:prstGeom>
  </p:spPr>
</p:pic>
```